eSentire, a managed detection and response (MDR) provider whose Atlas platform uses Claude for autonomous threat investigations, achieved 99.96% ransomware containment before any file encryption, according to Anthropic's customer case study on the company. The case study sets this against an industry average of 44%, the share of ransomware attacks stopped industry-wide before encryption, and notes that eSentire's result is more than double that figure.